Creating secrets, enforcing access controls and gathering up form submissions are three tasks on a Netlify site that one Claude marketplace listing names as within reach of its plugin. They are offered as points along a wider span, since the listing claims that users can control all aspects of their site. The plugin making this claim is Netlify, listed at claude.com/marketplace/plugins/netlify.